**I thought starting a Claude Managed Agents session always took two requests, one to create it and one to send the first message. Can I cut that down?**

Yes, one request is enough. Pass `initial_events` to `client.beta.sessions.create` and the session comes back already running, with its first turn started by that same request. This Python example assumes `agent` and `environment` were created earlier and that `BETAS` is your beta list for Managed Agents calls:

```python
session = client.beta.sessions.create(
    agent=agent.id,
    environment_id=environment.id,
    title="OTel cookbook demo",
    initial_events=[
        {
            "type": "user.message",
            "content": [
                {"type": "text", "text": "Find the latest version of acme-billing."}
            ],
        }
    ],
    betas=BETAS,
)
print(f"session {session.id} is {session.status}")
```

The printed status is `running`. The request returns as soon as the turn starts, so open `client.beta.sessions.events.stream` to read what the agent does.